**Q: After a backup restore of `data/`, I was going to run the cert renewal command on every Docker Compose host of our MCP tunnel (Claude Enterprise). Fine?**

A: Not on every host. The restored server certificate can be expired, so it does need updating, but you use the first of these cases that matches the host:

1. **Your own server certificate:** copy the current one in with the copy command from certificate setup.
2. **An added host:** copy the certificate from the first host.
3. **The first host:** run the renewal command from the deployment directory:

```bash
docker compose run --rm -T setup renew-cert --output=dir:/data --renew-before=720h
```

Order matters: a first host that uses your own server certificate matches case 1 and gets the copy, not the renewal. Afterward, create both containers again.